**I saw "Compliance Settings" mentioned for organizations. Is that something I can only read through the Claude API, or can I change it too?**

Both are possible. In the Claude API beta reference, an organization's Compliance Settings have one path and two methods:

```
GET  /v1/organizations/compliance_settings
POST /v1/organizations/compliance_settings
```

Get Compliance Settings, the `GET` request, retrieves your organization's Compliance Settings. Update Compliance Settings, the `POST` request, updates them. Neither path contains an ID to fill in, so the URL is identical for reading and for updating, and only the HTTP method differs.